**What `reuse: false` doesn't remove in Claude Approvals**

Setting `reuse` to `false` in `.claude/approvals.yml`, or leaving the key out, doesn't clear everything at a push. Some approvals and classifier answers can still count, including these two cases:

* The push changes only files that no rule matches. Earlier approvals and answers can then stand.
* The diff returns to an earlier version. An approval, a Code Review pass, or an answer from a `repo/` or `org/` classifier that was given on that version can count.